The fingerprints match: an Owner at a food delivery company has confirmed that the Claude Enterprise MCP tunnel install holds the certificate authority (CA) that setup added. The engineer wants to test the order lookup tools right away, while the Helm rollout is still replacing pods.

The test has to wait until the new certificate is everywhere. What that means depends on the deployment tool:

- **Helm:** no old pod is left.
- **Docker Compose:** each added host has the new server certificate.

Once the condition is met, test the tunnel with a tool call. That result matters because a passing test is what allows the old CA to be revoked. If the tunnel is a research preview one in claude.ai, the procedure covers release 3.0.0 and later.